**Cost memo: what clearing context does to a prompt caching bill**

*To the engineer who owns our Claude API spend.*

You asked why removing tokens from a prompt can add charges. We use prompt caching, which lets a request reuse a cached prompt prefix, and we use context editing (beta, header `context-management-2025-06-27`), which changes that prompt. The two strategies affect the cache in different ways.

**Tool result clearing (`clear_tool_uses_20250919`).** Whenever content is cleared, cached prefixes become invalid and we pay cache write costs. Later requests can then reuse the newly cached prefix. A clearing that removes very little is a poor bargain, so we set a floor on it with the optional `clear_at_least` parameter:

```python
{
    "type": "clear_tool_uses_20250919",
    "clear_at_least": {"type": "input_tokens", "value": 5000},
    "exclude_tools": ["web_search"],
}
```

This edit ensures that at least 5,000 tokens go each time clearing takes place. The `exclude_tools` list has a separate purpose: the tools it names, here `web_search`, are excluded from being cleared.

**Thinking block clearing (`clear_thinking_20251015`).** The control for this strategy is `keep`, which sets how many recent assistant turns retain their thinking blocks. While those blocks stay in context the cache is preserved, so we can get cache hits and reduced input token costs. When they are cleared, the cache is invalidated at the point of clearing, and in exchange we regain room in the context window.

**What to decide.** For each workload, tell us which matters more, cache performance or context window availability. We will choose `keep` from that answer, and size `clear_at_least` so that each tool result clearing justifies the cache write it causes.